An architecture firm has a `cost_code` tag in claude.ai, and a developer there is preparing a monthly spending summary per building job. Much of the staff's Claude use happens in standalone chats and Cowork sessions, so she needs colleagues to be able to label those with a job's code.

That ability is controlled per tag. An owner opens the tags page in claude.ai, at claude.ai/admin-settings/tags, and sets the tag's **Chats and sessions** setting to **Optional** or **Required**. Members can then tag a chat or session that isn't in a project. These labels are called chat and session tags, and a Usage and Cost Analytics API report can count the labeled work along with projects. The developer should ask an owner to make the change as part of setup. The reports are in beta for eligible Claude Enterprise organizations.